**Repeated requests to `downloads.claude.ai` from Claude Desktop on 3P**

Network logs for Claude Desktop on third-party (3P) can show a request to `downloads.claude.ai` when the app launches and again every 5 to 15 minutes, even on a device set up with the offline installer. If a firewall blocks it, users can still start sessions and nothing else in the app is affected. The model picker goes on showing the names and effort options from the last successful fetch, or those that shipped with the app. What the app is requesting is the signed model catalog, which supplies the picker's labels.